# Worked example: predicting the result of six Claude Code hook runs

Claude Code combines a hook's exit code, its stdout and the event to reach an outcome. "Valid JSON" below means one JSON object that passes schema validation.

**Run 1: `PreToolUse`, valid JSON, exit 1.** The run is a success. Claude Code sets the exit code aside, and the fields alone determine what happens to the tool call. If the hook's failure blocks the action, as with `onFailure` set to `"block"`, the run is a failure instead.

**Run 2: `PreToolUse`, valid JSON returning `"allow"`, exit 2.** The call is blocked. The fields are read, but `"allow"` can't override exit 2 on this event, and `continue: false` can't either.

**Run 3: `PreToolUse`, JSON with a syntax error between its braces, exit 0.** This is a non-blocking error, and exit 1 or a schema validation failure would give the same result. The call proceeds without the intended fields unless the hook's failure blocks the action. The `<hook name> hook failed` notice carries the parse or validation message needed for the repair.

**Run 4: `WorktreeCreate`, valid JSON, exit 1.** Unlike run 1, the JSON can't rescue this run. Worktree creation fails on any non-zero code.

**Run 5: `WorktreeRemove`, exit 1.** Removal fails if the directory still exists afterward, a condition that applies to every non-zero code.

**Run 6: `Elicitation`, valid JSON with `hookSpecificOutput`, exit 1.** Claude Code ignores `hookSpecificOutput`, which it applies only on exit 0. `ElicitationResult` behaves the same way.